`slack_team_id` identifies the subject of the claim in the Claude Compliance API's `slack_workspace_claim_revoked` activity, which records that a Slack workspace or Enterprise Grid organization was disconnected from the organization for Claude in Slack. The string is a Slack team id when `scope` is `workspace`, and it is an Enterprise Grid org id when `scope` is `enterprise_grid`. Read `scope` to tell the two apart. Never rely on the value's prefix, because legacy workspaces exist with E-prefixed team ids.